**Why project tool servers vanished from Code sessions on older machines**

The morning after a configuration push, several developers at a fintech startup report that their own tool servers, and those their repositories declare, are missing from Code sessions in Claude Desktop. Colleagues on newer versions see nothing wrong.

The administrator had deployed a `managedMcpServers` list in which every entry had `transport` set to `policy-only`. Claude Desktop v2.110.0 (2026-09-15) introduced that value, which sets `toolPolicy` for a plugin-provided MCP (Model Context Protocol) server without connecting to or launching anything.

Releases earlier than v2.110.0 cannot read `managedMcpServers` at all when every entry is `policy-only`. Until they update, they leave out of Code sessions the MCP servers that users added themselves or that a project's `.mcp.json` declares.

A list made only of `policy-only` entries should not be deployed until every device has updated. The administrator withdraws it and keeps the same permissions in `orgPluginSettings` while earlier releases are in use.